The visual separation guidelines of the 3-statement-model skill, found in the model-builder plugin of Anthropic's anthropics/financial-services repository, specify four kinds of border for a financial model. A thin vertical border goes between historical columns and projected columns. A thick bottom border follows section totals, with Total Assets given as the example. Subtotals receive a single bottom border, and grand totals receive a double bottom border.